**Browsing and changing plugin marketplaces (Anthropic TypeScript SDK, beta)**

Seeing an organization's plugin marketplaces takes a GET on /v1/organizations/plugin_marketplaces, typed as `BetaPluginMarketplacesPageCursor`. One marketplace is addressed by ID at /v1/organizations/plugin_marketplaces/{marketplace_id}, where GET fetches it and POST modifies it, with a `BetaPluginMarketplace` coming back either way. The Anthropic TypeScript SDK wraps these requests as `list`, `retrieve` and `update`, all found on the beta resource `client.beta.organization.pluginMarketplaces`.

```ts
const marketplaces = await client.beta.organization.pluginMarketplaces.list({ ...params });
const one = await client.beta.organization.pluginMarketplaces.retrieve(marketplaceID, { ...params });
const changed = await client.beta.organization.pluginMarketplaces.update(marketplaceID, { ...params });
```